`CitationsConfig` and `CitationsConfigParam` are two object types in the Claude Messages API, and each has a single boolean field named `enabled`. In `CitationsConfig`, the `enabled` field has a default value of `false`. In `CitationsConfigParam`, the `enabled` field is marked optional, so an object of that type may leave it out.

```text
CitationsConfig
  enabled: boolean            (default: false)

CitationsConfigParam
  enabled: optional boolean
```